Claude 3 Haiku had the fastest comparative latency at the time of the Claude Cookbook guide "Retrieval augmented generation", published July 2, 2024, according to that guide's evaluation. Speed was presented as only one side of model selection: the same evaluation held that a model should be chosen to balance speed and output quality for the specific requirements of the use case.